**How to follow agent memory documents through the Claude Compliance API**

An agent memory document belongs to a memory store, and the activity feed at `GET /v1/compliance/activities` reports events for both. These steps assemble a history for one store.

1. **Request the relevant types.**

   ```http
   GET /v1/compliance/activities?activity_types[]=platform_memory_store_created&activity_types[]=platform_memory_store_updated&activity_types[]=platform_memory_created&activity_types[]=platform_memory_deleted
   ```

   Keep fetching pages until `has_more` is `false`.

2. **Group by `memory_store_id`.** All four types carry it, in a form such as "memstore_01HX...". `platform_memory_store_created` marks the creation of the store, and `platform_memory_store_updated` appears when the store's name, description or metadata was updated.

3. **Group documents by `memory_id`.** A `platform_memory_created` entry (PlatformMemoryCreated object) means a memory document was created, and its `memory_id` looks like "mem_01HX...". A `platform_memory_deleted` entry (PlatformMemoryDeleted object) means a document was deleted.

4. **Record `memory_version_id` when it is present.** This optional ID, such as "memver_01HX...", links the event to the version history. On a creation it is the version that the change produced. On a deletion it is the deletion tombstone, the version produced by deleting the document.

5. **Read `workspace_id` as the scope of the request.** On `platform_memory_created`, this optional field (for example "wrkspc_01HX...") is the workspace the request was scoped to. With organization-scoped credentials it is the organization's default workspace. If the store is account-scoped, the value may differ from the workspace where the store was created, so do not use it to infer the store's origin. `platform_memory_deleted` also has an optional `workspace_id`.